**Handling a 403 when updating a plugin marketplace**

Code that receives HTTP 403 from `POST /v1/organizations/plugin_marketplaces/{marketplace_id}` in the Claude API can inspect `error.details.error_code` in the response body. Beyond the general HTTP errors that every method may produce, Update Plugin Marketplace has one listed code for that field, `sandbox_egress_restricted`. A 403 is also the response when the target is a member's personal marketplace. The Plugins API is restricted to Claude Enterprise organizations, leaving out those with HIPAA readiness enabled and Claude Platform (Claude Console) organizations.